**Q: My logs show `cma-dispatcher` handing off the same work id several times. Duplicate delivery bug?**

A: Not necessarily, since repeated ids are expected. In the work queue that `cma-dispatcher` (anthropics/anthropic-cli) polls, the work id is the session id, so every item for one session has the same id. When a message arrives for a session whose worker has exited, the CMA API queues the item again. Once the `worker` container of the session's sandbox pod is gone, the dispatcher hands that same id off afresh, and the handoff resumes the session's suspended Sandbox. A session that receives messages after its worker exits will therefore show its id in more than one handoff.